A whole roadmap, backlog or feature list can be screened for privacy in one pass. The overview comes first: a table marking each activity 🟢 Proceed, 🟡 PIA required, 🟠 DPIA mandatory or 🔴 Stop, with its key condition or blocker, such as "Large-scale special category data" for a mandatory data protection impact assessment (DPIA). Every non-PROCEED item, including those needing a Privacy Impact Assessment (PIA), is then expanded. Anthropic's claude-for-legal repository calls this batch triage and defines it in `/privacy-legal:use-case-triage`, a privacy-legal plugin skill.